Users of an agent that builds mobile-app prototypes are happy with the results, but each long job is slow and costly. Before changing models, the developer can lower effort, the Claude API setting that trades cost for intelligence on the model already in use. Lower levels run faster and cheaper: on long coding tasks in Anthropic's tests, `medium` cost about 30% to 52% less than `high`, and `low` cost about two thirds less. Unlike caching, this lever can hurt quality. Scores dropped by up to 34 points depending on the task and the model, and by 3.3 points on one research agent. Because the range is that wide, the developer runs real prototype tasks at each effort level, plots score against spend, and picks a level only after seeing where quality falls.